**Keeping control of a Mac while Claude Code uses its apps**

People on macOS 15 or later can go on using their Mac while Claude operates the apps they allowed. This began on December 8, 2026, when Claude Code 2.1.340 moved computer use into the background for those macOS versions. The change is reversible, and the option that restores the previous way of working sits in `/config` under the name "How Claude uses the apps you allow".